Predicting an outcome from a dataset is something you can ask of Claude in the web, desktop or mobile app: attach the CSV, name the outcome to predict, and request a report if you want one. The model is trained in Python on your data, and Claude's explanation covers its steps, how good the model is and what results it produced. Such complex analyses run through code execution and file creation, the feature that gives Claude a sandboxed environment for running code.